Government ownership or control alone doesn't excuse an applicant from registration details: a lab, enterprise or fund in that position still gives them, as does a separate legal entity. Omitting them, along with the finance figure and majority owner, is for a public body such as a government agency, which collects a government web page naming it. An agency prompted for a business check should hold off and consult its account team or Anthropic support first. These are the public body rules of the Enterprise Frontier Safeguards (beta) application.